**The six npm packages allowed to have an install script**

Only six packages with install scripts may appear when a Verified organization pins npm packages by lockfile for the Claude plugin directory: `sharp` 0.33.5, `protobufjs` 7.2.5, `fsevents` 2.3.2, `esbuild` 0.18.20, `core-js-pure` 3.26.0, and `core-js` 2.6.12. Those stable versions or later qualify, and their optional packages must be in the lockfile. A package that carries other packages or its own lockfile must be replaced by a version that doesn't, or by shipped code. Its lockfile entry shows `bundleDependencies` or `hasShrinkwrap`.